A customer who works with Claude in the Microsoft Office add-ins, in Cowork, or in the Claude app on desktop and mobile can draw on IDC's forecasts, market data and research from that same place. These surfaces are among those supported because the integration is meant to function wherever the customer is already using Claude. The platform in question is IDC Quanta, from IDC Research (IDC).